Exception wording can change without notice, which makes it an unreliable thing to branch on. For that reason, contributors to Anthropic's Python SDK must not distinguish one case from another by looking at what an exception's text says, whether the exception is a `TypeError` or something else. The CLAUDE.md file of anthropics/anthropic-sdk-python records this design mistake as "Matching the text of an error".